Thinking tokens on Claude Fable 5.2 are billed as output tokens, and they count against the same `max_tokens` limit as the response text. A workload that ran on Claude Opus 4.8 without thinking runs with thinking on `claude-fable-5-2`, so its `max_tokens` value needs revisiting. The `effort` parameter controls how deeply the model thinks, and lowering it reduces thinking. Choose the level through a fresh effort sweep on your own evals, and don't carry over a setting tuned for Claude Opus 4.8.